**400 errors on continued fallback credit retries**

A retry that sends back a refused response's partial output for another Claude model to continue can end in a 400 error even in fallback credit's `best_effort` mode. If the token fails, that mode errors on models that reject prefill, while `strict` mode errors regardless. If the request is one that can't be continued at all, the mode makes no difference and the answer is a 400. Because the error comes back instead of an outcome, this beta feature never reports the reason `continuation_excluded`.